`CallToolRequestParams` is the top-level schema that Model Context Protocol (MCP) proposal SEP-1319 (created 2025-08-08, status Final) defined for the parameters of a `tools/call` request. It extends `RequestParams` and holds a `name` string and optional `arguments`. The method definition `CallToolRequest` simply refers to it, as these TypeScript interfaces show:

```ts
export interface CallToolRequestParams extends RequestParams {
  name: string;
  arguments?: { [key: string]: unknown };
}

export interface CallToolRequest extends Request {
  method: "tools/call";
  params: CallToolRequestParams;
}
```